Deep into a long database migration session, Amina wants Claude Code to think through the next steps before touching anything, and she also wants to pull in her team's packaged instructions for schema reviews. She hesitates, fearing that new instructions will force the whole history to be processed again.

Plan mode and skill loading are designed differently. In Claude Code both append their instructions as conversation messages. Prompt caching matches the start of each request, the prefix, and the conversation comes last, so appended instructions leave the cached prefix intact.

She should watch for an accompanying model switch, since each model has its own cache. The `opusplan` feature can switch between Opus and Sonnet when plan mode is toggled. A skill whose `model` value applies and differs from the session's current model also makes that turn a model switch, with no cache hits on the history.